**`apiKeyHelper` output and the request header check**

`apiKeyHelper` is the Claude Code setting that names a command whose output supplies an API key. That output never gets as far as the request header check, which looks for characters HTTP headers can't carry. Claude Code validates it earlier, at the moment the script runs. Output that a header couldn't carry fails at that point with the message `Your apiKeyHelper script is failing`.